**Fallback entries are independent of one another**

A fallback entry is one item in the list given to the Claude SDKs' client-side refusal fallback middleware (beta). For each retry after a refusal, the middleware goes back to the original request and applies that one entry. Nothing accumulates along the list, so an entry's settings affect its own retry only. A change that several retries need has to appear in each of their entries.